**Q: Everyone takes the MBE for the multiple-choice part of the bar, including NextGen takers, right?**

Not according to the bar-prep-questions skill in the law-student plugin of Anthropic's claude-for-legal repository. Its note on terminology says that the traditional UBE uses the MBE, the Multistate Bar Examination, for its multiple-choice portion. The NextGen Bar Exam, it says, replaces the MBE with its own integrated multiple-choice and short-answer question sets.

The distinction matters when you use the skill's MBE mode. For a student sitting the NextGen exam, Claude is told to generate NextGen-style questions in place of classic MBE questions and to say that it is doing so.